The **Open session** control takes an administrator from an excerpt in a Claude Managed Agents risk detection finding to the whole session. To reach it, expand the finding, whose **From the transcript** section shows the evidence for the flag, and open one of the excerpts. Clicking **Open session** there makes the full session available to read when the excerpts alone don't give enough context.